The team building a discharge-summary drafting tool for hospitals will send protected health information (PHI) to the Claude API. Its project plan lists two separate approvals to obtain from Anthropic, one for HIPAA and one for zero data retention (ZDR).

Only the first is needed. HIPAA-ready API access is designed as an alternative to ZDR for organizations handling PHI, so ZDR is not required on top of it.

The arrangements work differently. ZDR prevents customer prompts and responses from being stored at rest after the API response is returned, except where needed to comply with law or combat misuse. Under HIPAA readiness, data can be retained with safeguards that protect PHI. Their feature sets differ as well: context editing (`context_management`), for example, is ZDR eligible but not HIPAA eligible. The team checks each feature it uses against HIPAA eligibility.